# Review comments on a draft description of Claude Desktop on Claude for Government

An administrator drafted five statements to explain the product to colleagues. Each needs a correction.

**Draft:** "All sign-in credentials on the device are encrypted."
**Comment:** Narrow this. Operating system encryption (macOS Keychain on Mac, DPAPI on Windows) protects OAuth tokens for the built-in Microsoft 365 connector and for connectors an administrator adds. Sign-ins to a server declared by a plugin follow a different storage method and are unencrypted on Windows and Linux.

**Draft:** "Everything executes in a sandbox."
**Comment:** Hook commands and local MCP (Model Context Protocol) servers are exceptions. They run as programs with the user's own account, beyond both the sandbox virtual machine and the Code session sandbox.

**Draft:** "An artifact can call connector tools without the usual checks."
**Comment:** The settings that govern Claude's direct connector calls govern artifacts too. A tool that an administrator switched off is refused, and a tool needing approval on every use waits for the user to approve each call.

**Draft:** "The audit log is uploaded to Anthropic."
**Comment:** Chat and Cowork sessions write the log to the user's disk, and the app leaves it there. It holds prompt text, Claude's responses, tool inputs and results, and permission decisions.

**Draft:** "Past conversations can be pulled from the Compliance API."
**Comment:** That server-side API covers identity and configuration events. It contains neither conversation content nor tool calls.